**Q: If I edit my profile with `/ip-legal:customize`, how do the ip-legal plugin's other commands change?**

The customize skill, part of the ip-legal plugin in Anthropic's claude-for-legal repository, tells Claude to explain downstream effects before writing a change, and gives three examples. Adding a new trademark watch class makes `/portfolio` include that class in watch reports and makes `/infringement-triage` route findings for it accordingly. Moving enforcement posture from aggressive to middle makes `/cease-desist` offer cure-letter drafts as a first option for ambiguous cases, instead of going straight to a cease-and-desist letter (C&D). Adding a new ship-blocker open source license makes `/oss-review` fail reviews that include that license, rather than warning.